A Jamf administrator at a public health agency is building the settings payload that will connect Claude Desktop on staff Macs to Claude for Government. She needs to know which preference domain to target and whether to assign the profile per person or per computer.

Claude Desktop on macOS reads managed preferences in the `com.anthropic.claudefordesktop` domain. Her management system should install the profile for the whole computer, as a machine profile, and not for one user account. Every key stays in that one profile, and every value is a string:

```xml
<key>bootstrapUrl</key>
<string>https://<claude-for-government-host>/gateway-api/user/bootstrap</string>
<key>disableDeploymentModeChooser</key>
<string>true</string>
<key>deploymentMode</key>
<string>3p</string>
```

She substitutes her agency's Claude for Government host in the address. The `deploymentMode` key is required on Claude Desktop 4.16336.0 or later, and earlier versions read `disableDeploymentModeChooser`.